An operations engineer at a furniture retailer inherited a Kubernetes cluster that connects the company's inventory tools to Claude. A colleague installed the connection months ago with `helm`, and nobody wrote down which build went in. The engineer wants to know what is running before planning an upgrade.

The install is an MCP tunnel in Claude Enterprise, and its deployed software is called the tunnel stack. Anthropic lists every release of that stack under its Helm chart version, so the chart version is the name to look for. Because this install was made with `helm`, one command reveals it:

```bash
helm list -n mcp-tunnel
```

If the output shows chart version `3.0.0`, the cluster runs release 3.0.0. A Docker Compose install is identified differently, through the image digests in its `.env` file.